Backward compatibility in the Anthropic TypeScript SDK (`@anthropic-ai/sdk`) is taken seriously so that developers can rely on a smooth upgrade experience. It has limits within minor versions, though. A minor release may change library internals that are technically public but not intended or documented for external use. It may also include backward-incompatible changes that aren't expected to impact the vast majority of users in practice. Changes affecting only static types can appear in minor versions too.